**A supplier sent me its rates as a PDF contract. How do I get them into itinovo with Claude?**

Use the `load-supplier-price-list` skill of the itinovo CRM plugin, which is listed in the Claude marketplace. It loads a supplier's price list or contract into itinovo, the CRM for travel agencies, tour operators and DMCs, as the supplier together with its rates. The listing says those rates are broken down by season, room, board and occupancy. A PDF is one of three input types that it names. The other two are a spreadsheet and a web page that the user opened.